**`ant apply` with no file arguments**

Run bare, `ant apply` reconciles every file that `claude-lock.json` already tracks. `ant apply` is the command in Anthropic's `ant` CLI (2.18.0 or later) that syncs Managed Agents resources from repository files, and `claude-lock.json` is the file where it records the ID of each resource. The bare form suits later runs, after the files have been applied once by name.

```sh
ant apply
```